One helper function in a subtitle-translation tool builds every payload, and the tool sends that payload to be measured before each real call. The developer notices that switching on the summarize option leaves the measurement unchanged and suspects a bug.

This is expected. The token counting endpoint ignores `compaction`, the parameter that triggers on-demand compaction (beta, header `compact-2026-09-04`) on the Messages API. The endpoint remains useful for deciding when to compact: send the same messages, then compare the count with a chosen limit below the model's context window.

There is one case where the parameter matters to token counting. If `compaction` is set and `messages` include an async tool's `tool_result` block with `status: "running"`, the counting request returns a 400 error, just as the compaction request would. That holds while the block stays in `messages`, even after the tool finishes.